Microsoft's Playwright plugin showed 319,887 installs on its listing in the Claude marketplace, found at claude.com/marketplace/plugins/playwright. The plugin is an MCP server for browser automation and end-to-end testing. It enables Claude to interact with web pages, fill forms, click elements, take screenshots and perform automated browser testing workflows.